# Stakeholder questions about Claude Code on Claude Enterprise

**Developers: What can we use that Claude Console (API) does not offer?**
Claude Enterprise adds Claude Code on the web, Claude Code on mobile, Claude Code in Slack under the name Claude Tag, and Code Review. These surfaces are not available on Console.

**Procurement: Can we buy through a channel we already have?**
If that channel is AWS Marketplace, yes. Claude Enterprise is available there.

**Security: Can we stop developers from running `--dangerously-skip-permissions`?**
Yes. Enterprise admins disable that Claude Code flag with `permissions.disableBypassPermissionsMode: disable`. They can also turn off auto mode with `disableAutoMode: disable` and force sandbox mode with `sandbox.enabled`. Console has no native UI for these settings.

**Security: Is data retention configurable?**
Claude Enterprise includes custom data retention controls.

**IT: How do we control which models people use?**
That depends on the product. For chat and Cowork, an admin sets an organization default model from the admin console. For Claude Code, the `availableModels` entry in managed settings restricts which models can be selected.

**Finance: Can we pull cost figures into our own reports?**
The Claude Enterprise Analytics API has usage and cost endpoints for programmatic reporting.

**Engineering leadership: Does that API show what each developer does with Claude Code?**
It returns per-user engagement along with Claude Code metrics: commits, pull requests and lines of code.

**IT: Is the Analytics API also how we automate administration?**
No. Programmatic organization management is covered by the Admin API.